**What `claude plugin details` prints**

The output of `claude plugin details` opens with the Claude Code plugin's name, version, description and source. A component inventory follows, covering skills, agents, hooks, MCP servers and LSP servers. After that come permissions, the projected always-on token cost (tokens added to every session), and a rounded per-component table. All token counts are estimates, and actual usage may differ.

```text
formatter 1.0.0
  Description: Formats and lints code on save
  Source: formatter@my-marketplace

Projected token cost
  Always-on:   ~146 tok   added to every session
```

The excerpt above shows two parts of the output for a plugin named `formatter`.